A logistics company ended its trial of Claude in the dispatch team's Slack workspace. Dev, the IT lead, expects to restart next quarter and worries that he'll have to reinstall the app and re-enter every credential.

He won't. When an Owner disconnects a workspace from Claude Tag, the product that brings Claude into Slack, the Slack app and its installation credential (the token it uses to read and post) stay in place so a workspace admin can pair again. Bundles, which hold credentials set up for Claude Tag, belong to the organization rather than the workspace, so they stay too. So do routines, meaning scheduled or run-once tasks, that members set up in one-to-one direct messages, and whatever Claude posted in Slack.

Dev does lose the workspace's sessions, transcripts, memory, channel routines, and scopes with their instructions and bundle bindings, because disconnecting deletes them.